The model ID is only one part of a move to a newer Claude model, and changing it alone can cause errors. Work through the new model's migration guide. Before switching, also check whether the model has data retention requirements, as some models such as Claude Fable 5.2 do. Audit your prompts against the new model, sweep its effort levels, and then set its score and cost per completed task beside those of the model you run today.